**What Anthropic keeps about Agent Proxy keys**

Agent Proxy keys for a self-hosted Agent Proxy are not stored by Anthropic, but each key's label, creator, and dates are kept until the organization is deleted. Every revoked key or token gets a record with no set expiry. Details of saved credentials, such as allowed hosts, type, creator, and last use, are copied to Anthropic's analytics systems without the secret itself. All of this holds for claude.ai/code sessions and Claude Tag sessions.